A radiology manager has sent the protocol team a long list of scanner settings and equipment requirements. The project lead must decide how much of it belongs in the protocol itself.

The clinical trial protocol template in the anthropics/healthcare clinical-trial-protocol skill divides this material in Section 8.2, Safety and Other Assessments, under "Radiographic or other imaging assessments." The protocol states the specific imaging required and, as appropriate, describes what is needed to perform the specialized imaging. Details on performing the imaging in a standard fashion, along with equipment specifications, may be described in the study's MOP or in a separate SOP, both documents apart from the protocol. This follows the template's approach of keeping the protocol's discussion of procedures at a high level. The lead names the scan and its requirements in the protocol and moves the manager's list to the MOP.